**What comes back for a background subagent**

For a subagent task running in the background, the `Agent` tool in the TypeScript Agent SDK returns an `agentId`, a `description`, the `prompt` and an `outputFile` string. It may add `isAsync` (typed as `true`), `resolvedModel`, `modelsUsed` and the boolean `canReadOutputFile`. The `content` and `usage` fields of a finished task are not part of this shape. Within the `AgentOutput` union, it is the variant with `status: "async_launched"`.

```typescript
// out: AgentOutput
if (out.status === "async_launched") {
  console.log(out.agentId, out.outputFile);
}
```